**Which Claude plans get the monthly recap**

Two brothers compare phones over dinner. The older one, a nurse with a Pro plan, has a summary of his month with Claude. The younger one uses Claude through his employer's Team plan and can't find anything like it.

The summary is Claude's monthly recap, which shows how a person works with Claude each month. The plan explains the difference. The recap is available on the Free, Pro, Max, and Ultra plans, and it is not available on Team or Enterprise plans.

A second condition applies on the four eligible plans: memory has to be turned on. Even a Pro subscriber doesn't qualify with memory off. Anthropic's changelog entry also noted that the recap was rolling out, so an eligible account might not have it yet.